Sergei administers Claude for a software company. He wants developers to have Claude Code and the operations staff to have Claude Cowork. He set up the permissions and attached them to each department's group, yet several people's access has not changed at all.

The feature he is using is RBAC (role-based access control). It controls who can access Claude Cowork, Claude Code and other Claude product surfaces through custom roles that are assigned to groups. One condition explains his symptom: custom roles apply only to users whose role is set to Custom. Someone on a built-in role is not governed by the custom role assigned to their group.

Sergei looks up the role of each unaffected person. Setting it to Custom makes the group's custom role apply to that person.